**Q: Federal grants are where a small nonprofit should focus, right? State and local money seems like a distraction.**

The grant-rfp-writer skill in Anthropic's Small Business plugin points the other way. Its `opportunity_sources.md` reference describes state and municipal portals as smaller, less competitive, and frequently a better fit for a small organization than federal money. It also lists corporate and community foundations, which run local giving programs. Those programs, it says, are often relationship-driven rather than competitive. Federal grants remain on the reference's list, through Grants.gov and agency forecasts, but by its account the state, municipal and local options frequently suit a small organization and should not be dismissed.